**Strategic context, dependency graphs and implementation prompts for AI agents**

A product team that wants its AI agents to receive strategic context, dependency graphs and implementation prompts can find a plugin for that purpose in the Claude marketplace. Its listing opens with the line "Connect AI agents to your Intent Layer," where Intent Layer is the plugin's term for the product team's side of the connection. The plugin is called Pathmode.